**The operator service account and customer token refreshes**

The operator service account of a Linked billing app (Claude Platform OAuth, beta) is the account that manages user profiles and, by default, can bill any linked customer. Customer token refreshes depend on it too. Once it is changed or archived, `auth.claude.com` answers every refresh of a working token with `unauthorized_client`. Unlike the usual handling of that error, which is to fix the cause and resend, sending the refresh again can't help here.